**`claude mcp add --transport ws` for my wss:// server. Why won't it take it?**

Because `ws` isn't a value that Claude Code's `--transport` flag accepts. A `wss://` address is a WebSocket MCP (Model Context Protocol) server, and Claude Code configures those through JSON. You can either write the entry in `.mcp.json` or pass it to `claude mcp add-json`:

```bash
claude mcp add-json socket-server \
  '{"type":"ws","url":"wss://mcp.example.com/socket","headers":{"Authorization":"Bearer YOUR_TOKEN"}}'
```

WebSocket servers authenticate through headers only, so supply a static token in `headers` or generate one at connect time with `headersHelper`. If you need OAuth or want to use the `--transport` flag, connect over HTTP instead.